**Why an AI answer can be wide-ranging, confident and wrong**

An educator may notice that an AI system will talk about nearly any subject, and also that it sometimes delivers a mistake in an assured tone. Both behaviors have the same explanation in the lesson "AI capabilities and limitations," part of Claude Academy's course AI Fluency for K-12 Educators. They come from the way generative AI is built: training on a huge volume of text, along with refinement so that it follows instructions.